**Telling viewers which connector they lack**

An empty panel doesn't tell a colleague what to connect. On a page that Claude Code published with live MCP connector data, calls use each viewer's own connectors by default, so someone without your GitHub connector gets no live pull request list. To spare them the guesswork, ask Claude before sharing to put a fallback message in each live section of the artifact, naming the connector required there. This applies to connector-backed artifacts on claude.ai, built with Claude Code v2.1.209 or later on a Pro, Max, Ultra, Team, or Enterprise plan.